Oliver tests the Android app of a home-lettings agency, and his checklist for the new support calls has three open questions: what preview setting is used, whether callers join automatically, and which camera is the default. He goes looking for where the code decides these things.

The video pattern in the partner-built Zoom plugin's Android Contact Center examples (GitHub repository anthropics/knowledge-work-plugins) sets all three on the video service, after `init` and before `fetchUI()` shows the interface:

```kotlin
service.setVideoPreviewOption(VideoPreviewOption.ZmCCVideoPreviewOptionDefault)
service.setAutoJoinWhenVideoCreated(false)
service.setUseBackwardFacingCameraByDefault(false)
```

The preview option is `ZmCCVideoPreviewOptionDefault`. Auto-join on video creation is set to `false`, and using the backward-facing camera by default is also set to `false`. Here `service` is the object returned by `ZoomCCInterface.getZoomCCVideoService()`. Oliver can compare the agency's code with these three lines and note any value the developers changed.